Marta is the build engineer for a travel journaling app, and she normally bumps dependencies in one batch without much review. The next batch would take ClaudeForFoundationModels from 0.1.4 to 0.2.0, and she wants to know whether that one deserves separate handling.

It does, because version 0.2.0, released on 2026-09-09 in the anthropics/ClaudeForFoundationModels repository, was flagged as containing a breaking change, meaning one that existing projects may have to adapt to. The change had two parts. The package adopted Xcode 27 beta 5, a beta version of Xcode. It also began replaying assistant turns, the model's earlier replies in a conversation, as the API sent them. Marta can pull this upgrade out of the batch, compare her build machines' Xcode version against Xcode 27 beta 5, and test multi-turn conversations before merging.